Several engineers who use Claude in Slack every day are missing from the per-person spend sheet at a large manufacturer. No error appeared. The analyst who built the sheet called `/v1/organizations/analytics/cost_report`.

That endpoint is the likely cause. In each time bucket, `cost_report` keeps just the top 100 combinations and says nothing about what it left out, so at larger organizations people can vanish from the results silently.

For per-user spend on Claude Tag (Claude's usage in Slack), the right call in the Analytics API is `/v1/organizations/analytics/cost`, with `claude_tag_user_id` in `group_by[]`. It is in beta, so each request needs the `anthropic-beta: analytics-usage-cost-2026-08-24` header, and the API is available on Claude Enterprise plans. The analyst should also follow `next_page` whenever `has_more` is `true` to collect all rows.